**`client.beta.organization.claudeTag` in the Anthropic TypeScript SDK**

`client.beta.organization.claudeTag` is the beta namespace that the Anthropic TypeScript SDK provides for administering Claude Tag in an organization. Its resources are `slackChannels`, `slackWorkspaces` and `bundles`. Each one maps to HTTP paths under `/v1/organizations/claude_tag/`, where the camelCase SDK names appear as `slack_channels`, `slack_workspaces` and `bundles`.

```typescript
client.beta.organization.claudeTag.slackChannels   // /v1/organizations/claude_tag/slack_channels
client.beta.organization.claudeTag.slackWorkspaces // /v1/organizations/claude_tag/slack_workspaces
client.beta.organization.claudeTag.bundles         // /v1/organizations/claude_tag/bundles
```